**Does the API pick a version if I leave it out?**

*I trimmed my Compliance API Security posture request down to the URL and the key, thinking the version header was optional and would default to the latest. Now it's a 400.*

On this endpoint `anthropic-version` is required, and a request that lacks it returns 400. Put the header back. The documented example request uses the value `2026-10-21`:

```bash
curl --fail-with-body -sS \
  "https://api.anthropic.com/v1/compliance/organizations/91012d09-e48b-438e-a489-1bebfd8fa6f9/security_posture" \
  -H "x-api-key: $ANTHROPIC_COMPLIANCE_ACCESS_KEY" \
  -H "anthropic-version: 2026-10-21"
```

Replace the UUID with your own organization's. If the 400 persists with the header in place, check the URL for a query string, because the Security posture endpoint also returns 400 for any query parameter.